`ThinkingConfigParamOfEnabled(budgetTokens)` gives thinking, Claude's internal reasoning, a fixed token budget, and that mode is removed on Fable 5/5.1/5.2, Mythos 5/5.1/5.2, Opus 4.7+ and Sonnet 5+. Sending it from the Anthropic Go SDK to any of them, Claude Opus 5.5, Claude Opus 5.6 and Claude Sonnet 5.6 included, returns a 400 from the Claude API. Adaptive thinking, where Claude decides how much to reason, is what these models use:

```go
adaptive := anthropic.ThinkingConfigAdaptiveParam{}
thinking := anthropic.ThinkingConfigParamUnion{OfAdaptive: &adaptive}
```